**Setting up the top of a C# file for automatic tool execution**

A developer starting a C# program around Claude's tool runner (beta), the SDK feature that executes tool calls in a loop, can copy the header of Anthropic's example. The request parameters and schema type there come from the beta side, so `MessageCreateParams` and `InputSchema` are aliased to `Anthropic.Models.Beta.Messages`. The model constants are the exception: `Model` resolves to `Anthropic.Models.Messages.Model`, a path with no `Beta` segment. Four plain imports precede the aliases.

```csharp
using System.Text.Json;
using Anthropic;
using Anthropic.Helpers.Beta;
using Anthropic.Models.Beta.Messages;
using MessageCreateParams = Anthropic.Models.Beta.Messages.MessageCreateParams;
using InputSchema = Anthropic.Models.Beta.Messages.InputSchema;
using Model = Anthropic.Models.Messages.Model;

var client = new AnthropicClient();
```